Priya administers laptops for a game studio with Mac, Linux and Windows (WSL2) machines. She plans to push her new Claude Code restrictions to everyone on Monday and worries that build tools will break for two hundred people at once.

A Bash sandboxing policy, which has the operating system limit where Claude's shell commands can write and which servers they can reach, should first be tried on one computer per platform. On each test machine Priya runs the programs her teams really use, and she includes programs that write to the macOS Keychain.

When a program fails under the policy, she looks up its error in Claude Code's Troubleshoot Bash sandboxing guide to find the matching setting. She then adds that setting to her managed settings, the organization-wide policy she delivers to the computers.